A typed message can spell out the edits a teacher wants, which a selected option has no way to do. For that reason Claude, having shown a lesson draft in chat, is told to ask about next steps in ordinary chat text. The wording given begins "Want anything different? Tell me here". Any requested edits go into the chat draft, which Claude then shows again, as revisions are quick before documents exist. This follow-up belongs to Step 4 of the `k12-lesson-plan-creation` skill published by Anthropic.